Experience at Google on Gemini and Waymo is what a two-founder startup gained when it hired its CTO, a step it took only after finishing its first prototype. The three-person team then saw its velocity multiply again with the launch of Claude Code, by the account Anthropic published on November 17, 2025. The CTO was Christopher Minge, and the company was Vulcan Technologies (YC S25).